"Back to app" is an option at the bottom of the new Organization settings menu on Claude Team and Enterprise plans. Selecting it leaves Organization settings and returns you to Claude. The option is conditional: it may not be displayed, so it can be used only when it appears in your menu.